A weather-alert app already has a job that reads daily Claude token counts, and its new maintainer must replace the credential. The job calls the legacy Usage and Cost API, supported for Claude Console organizations. Its endpoints are part of the Admin API, so Admin API credentials are required. Three kinds qualify: a Console Admin API key (it begins `sk-ant-admin01-...`), an access token with the `org:admin` scope, or a personal or service account key scoped to the organization. Keys scoped to one workspace don't work. With an Admin API key, the cURL call looks like this:

```bash
curl "https://api.anthropic.com/v1/organizations/usage_report/messages?\
starting_at=2025-01-08T00:00:00Z&\
ending_at=2025-01-15T00:00:00Z&\
bucket_width=1d" \
  -H "anthropic-version: 2026-10-21" \
  -H "x-api-key: $ANTHROPIC_ADMIN_KEY"
```

The request returns the organization's daily usage for those seven days.